**`service_account_workspace_member_deleted`**

`service_account_workspace_member_deleted` is the `type` value in a successful response from the Claude API's Delete Service Account Workspace Member endpoint. The object also has `service_account_id`, a tagged ID of the form `svac_...`, and `workspace_id`, a tagged ID of the form `wrkspc_...`, both as named in the delete request. With placeholder IDs, a 200 body looks like this:

```json
{
  "service_account_id": "service_account_id",
  "type": "service_account_workspace_member_deleted",
  "workspace_id": "workspace_id"
}
```